**How does the `/written-consent` skill know who has to sign, and what else is on its signatory checklist?**

Names come from the board composition stored in `~/.claude/plugins/config/claude-for-legal/corporate-legal/CLAUDE.md`. The skill, part of the corporate-legal plugin in Anthropic's claude-for-legal repository, lists those people as the required signatories for unanimous consent. Two further entries follow. Conflict disclosures read either none or name a director with a disclosed interest, with a prompt to confirm whether recusal or disclosure is appropriate. The state-law notice line shows the rule confirmed for the state of incorporation or marks it to confirm:

```
Conflict disclosures:
[None / [Director Name] has a disclosed interest — confirm whether recusal or disclosure is appropriate]

State law notice: [confirmed-rule-for-state-of-incorporation / confirm]
```